`InstructionsLoaded` is a Claude Code hook event, added in version 2.1.69 (March 5, 2026), that fired when CLAUDE.md or `.claude/rules/*.md` files were loaded into context. That release also added fields to hook data. Hook events gained `agent_id` for subagents, and `agent_type` for subagents and for `--agent`. Status line hook commands gained a `worktree` field when running in a `--worktree` session; it held the name, path, branch and original repo directory.